**Questions a product manager asks about App Attest**

These answers concern iOS and macOS apps that reach Claude with App Attest, through the Claude for Foundation Models Swift package (beta, OS 27 betas required).

*Do we have to build a backend to hide our API key?*
No. With App Attest the app calls the Claude API straight from the device. It contains no API key, and the team runs no proxy. The method is available only for requests sent to the Claude API at `api.anthropic.com`.

*Who pays for what our users do?*
Usage is billed to our workspace.

*Can the token tell a free user from a subscriber?*
It cannot. App Attest identifies the app, and its tokens hold nothing about the person using it. Tiers, quotas and any other per-user rules have to be handled in the app.

*Which models can the feature use?*
Any Claude model that is available to all customers. Models that need special access, such as Claude Mythos models, are excluded, and so are relaxed safeguards. An organization that holds such access through the Cyber Verification Program or a similar program still cannot extend it to the app, because anyone can install the app.

*Does model choice affect the App Store listing?*
It can. Covered Models, a group that includes Claude Opus 5.6 and Claude Fable 5.2, require 30-day data retention. When the app calls one of them, Anthropic keeps the response and the request, along with the earlier messages that the request contains. That retention should be declared in two places: the App Store privacy details and the app's privacy policy.